A public library's catalog-search project has one maintainer on Ubuntu and another on Windows. Both administer the library's Claude Console organization, and they want a single install line for the command-line tool that they can share.

The curl installer for the `ant` CLI runs on macOS, Linux and WSL, and it installs the latest version, which an `org:admin` sign-in requires:

```bash
curl -fsSL https://platform.claude.com/install/ant.sh | sh
```

The Ubuntu maintainer runs it in an ordinary terminal. The Windows maintainer runs the same line inside Windows Subsystem for Linux (WSL).

One condition applies to the Windows setup. After signing in with the CLI inside WSL, he should run his admin scripts inside WSL too, so that the code finds the sign-in. Each maintainer can confirm the install by checking `ant --version` against the newest release on the `anthropics/anthropic-cli` GitHub releases page.